**What are the side effects of `internal` on `safeguards_storage`? I only meant to stop using our bucket.**

The setting does more than change a destination. When an Admin API request sets a workspace's `inference_data_privacy.safeguards_storage` to type `internal`, that workspace comes off Enterprise Frontier Safeguards (EFS, in beta).

Its data routing changes too. After the change takes effect, which isn't immediate, new Sealed Safety Data from the workspace goes to Anthropic-managed storage rather than to your customer-owned Amazon S3 bucket. One exception applies: a workspace that returns to Legacy Zero Data Retention (ZDR) doesn't send its new Sealed Safety Data to Anthropic-managed storage.

If the workspace should stay on EFS, don't set this field to `internal`.